# Converting out of PDF and into PDF with the Avanquest PDF API Extension

Claude Desktop can convert documents through the Avanquest PDF API Extension, a Claude marketplace plugin built as an MCP (Model Context Protocol) server in front of the Avanquest PDF API. Among its features the listing names "converting PDFs to multiple formats and back," and the tool list shows which formats belong to each direction.

| Direction | Tool | Format on the other side |
|---|---|---|
| From PDF | `pdf_convert_to_word` | Word |
| From PDF | `pdf_convert_to_powerpoint` | PowerPoint |
| From PDF | `pdf_convert_to_excel` | Excel |
| From PDF | `pdf_to_text` | text |
| From PDF | `pdf_to_json` | JSON |
| Into PDF | `html_to_pdf` | HTML |
| Into PDF | `img_to_pdf` | image |
| Into PDF | `txt_to_pdf` | text |

Five tools take a PDF as the starting point, and three produce a PDF as the result. The two sets of formats differ. Text shows up on both sides, with `pdf_to_text` going out and `txt_to_pdf` coming in. Word, PowerPoint, Excel and JSON appear in tool names only as targets, while HTML and images appear only as inputs.

The names follow two patterns. Tools for Word, PowerPoint and Excel start with `pdf_convert_to_`, whereas the text and JSON tools use the shorter prefix `pdf_to_`. Each tool that creates a PDF is named for its input format and ends in `_to_pdf`.